**Briefing: Why Campfire Chose Claude and How Its Engineers Use It**

**Company.** Campfire provides modern accounting software to high-growth tech companies and relies on Claude to automate complex accounting tasks and reduce monthly close times. In Anthropic's case study it appears as a small, North American financial services company using the Claude Platform.

**Selection.** Campfire evaluated multiple AI models before settling on Claude. The case study, which refers to Claude without naming a model version, gives three reasons for the choice:

1. Claude showed superior performance in benchmarks that Campfire ran internally.
2. Anthropic supplied technical support and implementation blueprints, which accelerated Campfire's product development.
3. Anthropic had established trust in the industry, and that trust was essential for Campfire's accounting and finance customers, who are security-conscious.

**Build.** CTO Paul Nichols led the engineering team, which used Claude's financial "recipes" API framework for rapid deployment. John Glasgow, Campfire's CEO and Founder, described the experience this way: "Our engineering team found a lot of value in Anthropic's 'cookbook' to build AI into our product." The framework let the company optimize its roadmap so that it would save the largest number of customers the most time.

**Internal use.** Claude also has a role inside the company, apart from the product that customers use. The case study states that 100% of Campfire's engineering team uses Claude to accelerate feature development and deployment.